**Troubleshooting: `403 Forbidden` with an Enterprise Admin API key**

*Symptom.* A program that manages a Claude Enterprise organization sends its Enterprise Admin API key to an endpoint, and the call fails with `403 Forbidden`.

*Likely cause.* This status is what a call returns when the key is missing a scope, meaning a permission, that the endpoint needs. Read the error message, which names the scopes that the endpoint accepts, and compare them with the scopes on your key.

*Why you can't patch the key.* A scope can't be added to an Enterprise Admin API key once it exists. The fix is a new key. Before creating it, write down every scope that the program needs across all of its calls, so that the next endpoint doesn't fail the same way.

*Who can create the new key.* The person needs the primary owner or organization owner role. An organization owner is limited to Compliance API scopes on a key for their own organization. If the missing scope lies outside that set, ask the primary owner, who can select any scope.

*After creation.* Capture the secret immediately and put it in your secrets manager. It starts with `sk-ant-api01-`, and its full value is displayed a single time. Switch the program to the new key, check that its calls succeed, and then delete the old key on the API settings page in claude.ai.

*Sending the new key.* Either header form works for a key:

```
Authorization: Bearer <credential>
```

```
x-api-key: <credential>
```